**The Models API said this thinking type was supported, yet my call got a 400. Is it wrong?**

Probably not. `capabilities.thinking.types` in Claude's Models API is the right place for code to learn which `thinking` types a model supports, but support for a value doesn't promise that every request using it succeeds. Another setting can still cause a rejection, and the effort level is one example. Claude Opus 5 and Claude Haiku 5.5 accept `"disabled"` at `low`, `medium`, and `high` effort, then return a 400 error for it at `xhigh` or `max`.

When you parse `capabilities.thinking.types`, look at each key separately and don't infer one from another. Claude Mythos Preview shows why: it accepts `"enabled"` and `"adaptive"` but rejects `"disabled"`.